**Token counting for turn-scoped system messages**

Turn-scoped system messages, set with `clear_at: "next_user_message"` in a Claude Messages API beta, are counted according to what renders, meaning the text the model actually receives. After a later user message clears one, it remains in the `messages` array but adds no input tokens. That applies both to the usage reported in the response and to a token count of the request.